`limits.model_call_timeout` and `limits.stream_idle_timeout` are the two model call timeouts of a self-hosted Claude Managed Agents server. `limits.model_call_timeout` (`CMA_LIMITS__MODEL_CALL_TIMEOUT`, default `20m`) is how long one model call can run, with retries included, before the server cancels it. `limits.stream_idle_timeout` (`CMA_LIMITS__STREAM_IDLE_TIMEOUT`, default `5m`) is how long the call's response can deliver nothing before the server gives up that attempt. The first bounds the whole call, and the second bounds silence within one attempt.